Removing items from an AthenaHQ workspace through Claude relies on tools whose names start with `delete_`. Brand facts have `delete_brand_facts`, content has `delete_content`, locations have `delete_location`, pillars have `delete_pillars`, prompts have `delete_prompt` and topics have `delete_topic`. These six are among the tools listed for the AthenaHQ plugin in the Claude marketplace, a plugin for analyzing and improving a brand's AI visibility.